When a user hands over PDFs, URLs or articles and wants topics for LinkedIn posts, TechWolf's Content Studio plugin has a skill that turns such external material (files, URLs, research) into post ideas. Writing or developing drafts is explicitly outside its scope, according to the Claude plugin marketplace listing. The idea-generating skill in question is `brainstorm-linkedin`.